**The Room Template tag of the Zoom CRC API**

Room Template is a tag, or endpoint group, of five operations in the Zoom Conference Room Connector (CRC) API. As inventoried in the Zoom plugin's `crc.md` reference, `/crc/room_templates` handles listing templates and creating one. The path ending in `{templateId}` handles retrieving, updating and deleting a particular template.

```
GET    /crc/room_templates                ListRoomTemplates
POST   /crc/room_templates                CreateaRoomTemplate
GET    /crc/room_templates/{templateId}   GetaRoomTemplate
PATCH  /crc/room_templates/{templateId}   UpdateaRoomTemplate
DELETE /crc/room_templates/{templateId}   Deletearoomtemplate
```